The `workspace_id` keyword on a `create` call tells the Claude API which workspace a request from the Anthropic Ruby SDK is for. It is required when the API key in use isn't scoped to one workspace, and it is passed on each request, with a value of the form `"wrkspc_..."`.

```ruby
message = client.messages.create(
  model: :"claude-opus-5-6",
  max_tokens: 16000,
  workspace_id: "wrkspc_...",
  messages: [{ role: "user", content: "What is the capital of France?" }]
)
```